**Q: Our app prints a warning for one conflicting pair of settings. Am I right that the Claude Security plugin wouldn't report that pair as a finding?**

A: Yes. The plugin's configuration interaction audit, stage 3 of the attack-surface-analysis skill for Claude Code, records a rejected, warned-about or documented combination as covered and moves on. An inconsistent-combination finding is an assignment that the code requires excluded but the program accepts with no error, warning or documented description.

Each finding is classified by its traced consequence:

- A security feature is implicitly disabled, which is reported under class 1, implicit disabling combinations.
- An enabled feature is made unusable while its code stays reachable.
- Attack surface is left reachable.
- Mutually exclusive features have an undefined winner.